**Minimum button size for MCP Apps on mobile?**

*Currently using small text links in a row along the top. Too small?*

Likely, yes. For an MCP App (an interactive interface in a Claude conversation) on mobile, the minimum tap target is 44 x 44pt, per the Apple HIG and Material guidelines. Larger, thumb-friendly buttons are preferred over small text links.

Size isn't the only thing to change in that row. Leave enough spacing between interactive elements to prevent mis-taps. Move the primary actions within natural thumb reach, which means the lower portion of the screen. Keep them inside the safe area, the region not covered by Claude's mobile navigation bar and chat input, because the user can't interact with anything rendered outside it.